The developer of a birdwatching log wants Claude Code's help with two things this week: adding a feature that sends field notes to Claude for species suggestions, and turning the sightings data into slides for a club talk. She goes looking for add-ons to install for both.

For the first job, nothing needs installing. Claude Code ships with built-in commands and Agent Skills (packaged instructions Claude uses when relevant), and the open-source Claude API skill is bundled among them.

The second job is different. Anthropic's pre-built document Skills for PowerPoint, Excel, Word and PDF are not available in Claude Code. She can make the slides on claude.ai, where those Skills are active when creating documents, or call the Claude API with the `skill_id` `pptx` listed in `container.skills` and the code execution tool included.